Fonts, color schemes and layout can be chosen from context inferred from a prompt, and one Claude-based platform does this when it builds multi-page sites with booking flows, forms and navigation for complex requests. Anthropic's case study also gives a simpler example: a one-sentence request for a landing page for an indie electronic artist. The result was a full site with animation, embedded audio tracks and genre-matched visuals, needing very few follow-ups. The platform is Rocket.